**Q: I keep re-uploading the same style guide and repeating the same instructions in every Claude chat. Is there a better way?**

Create a project. Projects in Claude are persistent workspaces where you group related conversations, upload reference files, and set custom instructions. Your style guide would go in as a reference file, and your repeated directions would become the project's custom instructions. Projects also have RAG (retrieval-augmented generation), which is how Claude searches the files uploaded to a project so that its responses are grounded and accurate. With RAG for projects, Claude can search the style guide you uploaded when it answers.